**Valid host entries for restricting a vault secret**

`api.example.com`, `192.0.2.1` and `*.example.com` show the three accepted ways to name a host that may receive an `environment_variable` vault credential's secret: bare hostname, IPv4 address and `*.` wildcard. An entry such as `https://api.example.com`, `api.example.com:443` or `api.example.com/v1` isn't accepted, because URLs, ports and paths are excluded, and so are IPv6 addresses. No more than 16 entries fit. In the beta Claude API endpoint `POST /v1/vaults/{vault_id}/credentials`, they form the `allowed_hosts` array under `networking` of type `"limited"`.